**My personal `~/.claude/CLAUDE.md` was being picked up by the Claude Agent SDK until I added `settingSources: ["project"]` in TypeScript. Why did it stop?**

Setting the option explicitly replaced the default. With default `query()` options, both the `'project'` and `'user'` setting sources are enabled, so CLAUDE.md loads automatically. Once you set `settingSources` (or `setting_sources` in Python) yourself, you have to include every source whose CLAUDE.md you need.

Your list has only `'project'`, which covers `CLAUDE.md` or `.claude/CLAUDE.md` in the working directory. The file at `~/.claude/CLAUDE.md` belongs to `'user'`, so add it:

```typescript
settingSources: ["project", "user"]
```

An empty `settingSources` array means CLAUDE.md is not loaded at all.